The `Type` property of many beta classes in the Claude API C# SDK is a `JsonElement` in v13 (API version `2026-10-21`), filled in by the constructor. This applies to `required` properties that had a single-member enum in v12, such as `BetaManagedAgentsTextBlockType.Text`. `TextBlockParam.Type` already worked this way. Nearly all affected properties are on classes under `Anthropic.Models.Beta`: `Agents`, `DeploymentRuns`, `Deployments`, `Dreams`, `Environments`, `MemoryStores`, `Sessions`, `UserProfiles`, and `Vaults`.

```csharp
// v12 only
Type = BetaManagedAgentsTextBlockType.Text,
```